"Image-then-text" describes a prompt in which `image` content blocks precede the text block that asks about them. Claude models with vision support, `claude-opus-5-6` among them, work best with this order. The advice parallels the one for text prompts, where placing long documents ahead of the query improves results. It is a preference and not a requirement: images that follow the text, or are mixed in with it, still perform well. Choose image-then-text whenever the use case allows it.